**Writing a switch on `action` for attestation updates going to OCSF. What are the cases, and what's the default branch?**

For the Claude Compliance API's Security posture activity `org_security_control_attestation_updated`, the Open Cybersecurity Schema Framework (OCSF) 1.6.0 mapping has five named values and a fallback:

| `action` | `activity_id` | `type_uid` |
| --- | --- | --- |
| `attested` | `1` (Create) | `300401` |
| `changed` | `3` (Update) | `300403` |
| `renewed` | `3` (Update) | `300403` |
| `cleared` | `4` (Delete) | `300404` |
| `lapsed` | `11` (Deactivate) | `300411` |
| Any other value | `99` (Other) | `300499` |

The default branch does one extra thing: when `activity_id` is `99`, set `activity_name` to the `action` value itself. Note that `cleared` and `lapsed` are different cases, Delete and Deactivate respectively.